The `provider-upgrade` skill in the Pulumi plugin for Claude upgrades any Pulumi provider to a newer version and reconciles the diff that results from the upgrade. It is used when a user wants to upgrade or update a provider. That includes requests that involve editing files such as `package.json`, `requirements.txt` or `pyproject.toml`.